Eighteen models accept a chosen balance of thoroughness and token efficiency on two platforms with matching coverage: Claude Models on Google Cloud (Google managed) and Microsoft Foundry (hosted on Anthropic). By family, they are Claude Opus 4.5, 4.6, 4.7, 4.8, 5, 5.5 and 5.6; Claude Sonnet 4.6, 5, 5.5 and 5.6; Claude Haiku 5.5; Claude Fable 5, 5.1 and 5.2; and Claude Mythos 5, 5.1 and 5.2. Each platform lists this for the Messages API only, with no Managed Agents entry. The balance is chosen with the effort parameter.